Sofia founded a language-tutoring service and has an MCP connector for Claude. She worries about people who find the connector but have never used her product: they would have to leave, create an account on her site, and come back to finish connecting.

A connector author can add Claude as a sign-in option. With that in place, people can sign up for the author's product with their Claude account while they connect the connector. For Sofia, a newcomer becomes a user of the tutoring service during the connection itself, using the Claude account they already have.

This option concerns how people join her product. Her MCP server still has to meet the directory's review criteria, and she should still exercise every tool through the MCP Inspector and as a custom connector in Claude before submitting.